Camera mode is the Zoom Apps Layers API mode for virtual camera overlays, and it runs on CEF. The Zoom plugin's `zoom-apps-sdk` skill warns that CEF initialization takes time, which it calls a race condition. Draw calls such as `drawImage` and `drawWebView` may fail if they are made too early. The skill's recommended handling is to retry with exponential backoff, where the wait grows longer after each failed attempt.